build-library is the Timebase Atlas plugin component that creates a shared Timebase Atlas library or extends an existing one. The Claude marketplace listing explains what such a library contains: reusable entity types, properties, data types, enumerations, relationships and functions that several domains import. Timebase Atlas itself is described there as a knowledge graph for industrial data.